While inspecting a sign-in response from Zoom, a freelance developer notices a web address containing "eu" next to the access token. Her code has been calling the ordinary global address without trouble, and she wonders whether she has been doing it wrong.

The Zoom Plugin, a partner-built Claude plugin in Anthropic's knowledge-work-plugins repository, explains this in its API Architecture reference. The Zoom OAuth token response includes an `api_url` field that indicates the user's data region:

```json
{
  "access_token": "eyJ...",
  "api_url": "https://api-eu.zoom.us"
}
```

Appending `/v2/` to that value gives the regional base URL, which the reference says to use for data residency compliance. Her existing code is not broken, though. Regional URLs exist for compliance and are not required, because the global URL `https://api.zoom.us` always works regardless of the user's region.